# Runbook: keeping cache hits in long coding-agent sessions on the Claude API

**Scope.** This runbook covers agents that call the Claude Messages API, only ever append to their history, and use prompt caching with `cache_control` on the final block of each request. That marked block is the breakpoint.

**Why the setup normally works.** Old turns are never edited, so the entry written by the previous request still matches. The new request walks backward from its breakpoint and finds it. The arrangement holds while each turn adds fewer than 20 blocks.

**When cache reads disappear after a large turn:**

1. Note the block where the last write happened and the block that holds the new breakpoint.
2. Count positions starting with the breakpoint as number one. The lookback window covers 20 at most. A breakpoint on block 35 reaches block 16, which leaves an entry at block 15 one step out of range.
3. Collapse tool runs while counting. On the Claude API, consecutive `tool_use` blocks form one position, and consecutive `tool_result` blocks form one position. Twelve parallel file reads and their twelve results therefore take two positions. Parallel calls alone do not push the previous entry out of the window, so look at the other blocks that the turn added.
4. If the breakpoint moved 20 or more positions past the last write, the miss is explained.

**Prevention.** The lookback can discover only what earlier requests wrote. When sessions may grow that fast, add a second `cache_control` breakpoint closer to that position from the start, so a write accumulates there before a large turn depends on it.